Knowledge is one of four properties in the Claude Academy course "AI capabilities and limitations". The course holds that a large language model knows what appeared in its training data frequently, recently and consistently. Mainstream topics and popular languages are therefore strong areas, while anything rare, recent, niche or contested is weaker. Learners practice judging where a question sits on that spectrum, which tells them when to trust an answer and when to bring their own sources.